**What does Noma's "AI-DR" do for Claude?**

*I keep seeing AI-DR next to Noma's name. What does it stand for, and what would it catch in our Claude Enterprise organization?*

AI-DR stands for AI Detection and Response. Noma Security's AI-DR integrates with the Claude Compliance API, the interface that lets security platforms monitor Claude activity, and gives security teams continuous visibility into Claude Enterprise usage. It detects three kinds of problems: sensitive-data exposure, risky prompts, and policy violations. Detections come with full behavioral context. Before any Compliance API integration can connect to Claude Enterprise, the organization's Primary Owner has to enable the API from Organization settings > API, and an access key has to be created.